An operations engineer at a publisher has a puzzle. A Model Context Protocol (MCP) tool call with a very long argument passes through Cloudflare, yet an Apache server behind it refuses the same request. The argument is one that her team mirrors into an HTTP header.

Differing infrastructure limits are a likely cause. SEP-2243, the proposal created 2026-02-04 for header mirroring on MCP's Streamable HTTP transport, sets no header size limit of its own, but it noted that common HTTP infrastructure does. The range runs from 4–8 KB on some servers, such as Apache at about 8190 bytes, to 128 KB on others, such as Cloudflare.

She should look for `413 Request Entity Too Large` or `431 Request Header Fields Too Large`, the standard codes for rejecting oversized headers, and compare the header's size with each hop's limit. The current MCP specification covers changes made after finalization.